**Can I redeem credit on Sonnet 5 if `messages` contains `system` entries?**

*Claude Sonnet 5.6 declined a conversation where we insert `system` messages inside `messages`. Sonnet 5 is permitted, so I can retry there with the token, yes?*

You can retry there, but not with the token. Claude Sonnet 5 doesn't support `system` messages in `messages`, so your own retry must leave them out, and it must also send no fallback credit token.

Remove the messages only from the request that goes to Claude Sonnet 5. Your stored conversation history should keep them, so build the retry from a filtered copy. The same steps apply after a Claude Sonnet 5.5 refusal, where `claude-sonnet-5` is the only permitted fallback model.